An MCP (Model Context Protocol) server can change its tools, schemas, or behavior after it was approved, and the semantics of `list_changed` at that point remain an open question for the MCP Security Interest Group. Nobody is listed as champion for it. The group files the question on its discussion agenda under the heading of runtime drift.